**External Storage delete: `pending_configuration`, `available` and `active`**

Deleting an External Storage, Anthropic's record of a customer-owned Amazon S3 bucket in Enterprise Frontier Safeguards (EFS, beta), behaves according to the bucket's status. With `pending_configuration` or `available`, Anthropic deletes the record at once. With `active`, Anthropic refuses the Admin API delete. The organization's policy is a separate condition: while the policy lists the bucket, the delete is refused until you remove the bucket from the policy.